Permission to save a portfolio is needed only when a save is going to happen. If the analysis uses a portfolio that is already saved, there is no write to approve. The same holds when the analytics platform, such as BlackRock Advisor Center, isn't connected, when no holdings are available to build from, or when the platform's security search, which resolves each position, has failed. In all four situations the save request is skipped under the `/pre-meeting` skill, which prepares client review documents in Anthropic's Claude for Financial Advisors plugin.